**I want one shell alias for reading logs on our Helm-deployed Claude Enterprise MCP tunnel. Do the check commands share a common shape?**

They do. Each Helm log command follows this pattern, with `tunnel-client` or `mcp-proxy` as the container:

```bash
kubectl -n mcp-tunnel logs -l app.kubernetes.io/component=gateway -c <container> --prefix --tail=-1
```

Individual checks then add a time window or a filter. Tracing a failed request in the proxy, for example, adds `--since=15m`:

```bash
kubectl -n mcp-tunnel logs -l app.kubernetes.io/component=gateway -c mcp-proxy --prefix --tail=-1 --since=15m
```

Unless a step says otherwise, Helm commands use `values.yaml` and the name `mcp-tunnel`. If your install has another name, put that name in place of `mcp-tunnel` in each step and command, including on linked pages, so make the name a variable in your alias.